Three museum websites supply everything an audio-tour scriptwriter agent needs. It searches and reads pages, nothing more, yet its developer chose full internet access on the assumption that web lookups require it.

With Claude Managed Agents (beta), an agent relying only on the `web_search` and `web_fetch` tools can run under `limited` networking whenever its sites can be listed. In that mode, `allowed_hosts` governs those two tools as well, so the museums belong there:

```json
{
  "type": "limited",
  "allowed_hosts": ["art.example.com", "history.example.com", "science.example.com"]
}
```

Repeating the same sites in the `allowed_domains` setting of `web_search` makes that tool search them.

One side effect needs attention. A host in `allowed_hosts` is not reserved for the web tools; the cloud sandbox itself can reach it too.